Email setup on a self-hosted Claude Managed Agents server is a one-time job with three steps:

1. Add the SMTP server to the settings file.
2. Set `CMA_MAIL__PASSWORD` in the server's environment.
3. Restart the server. A check that is running fails when you do.

Afterward, `risk detection digest email: on` in the startup log confirms that the servers use the settings. Only then do you turn on risk detection, the feature that emails alerts, for your agents. Access to the self-hosted product is requested from your Anthropic account team.